**Q: We run Claude Code through an LLM gateway with `permissions.blockReadsOutsideWorkingDirectories` on. Auto mode still asks me about file reads. Shouldn't the classifier handle them?**

Not always. With that setting on (v2.1.257 or later), auto mode can still ask you to approve file-reading commands and commands the shell parser can't trace when you connect through a cloud provider, an LLM gateway or proxy, or the Claude apps gateway, or when there is no server-side review.

The classifier, the model that reviews actions in auto mode, can review a recognized file-reading command instead when both conditions hold:

- The command runs in a sandbox that enforces the read block.
- `sandbox.autoAllowBashIfSandboxed` is `true` in your user settings, managed settings, or the settings you pass with `--settings`.